A travel-booking product has an itinerary agent that lists a smaller visa-rules agent. Starting a session with the itinerary agent returns a 400 error, which puzzles the developer because its own model is current.

The cause is one level down. In Claude Managed Agents (beta), when a listed agent uses a retired model, creating a session with the agent that lists it returns a 400 error. Here the visa-rules agent's model was retired.

Two updates fix it, in order. First, the developer moves the visa-rules agent to a supported model, which gives it a new version. Second, she updates the itinerary agent so that its list references that new version, because a listing agent otherwise keeps the old one. The itinerary agent gains a new version too, so any version pins or scheduled deployments for it must move as well.